**Why MCP tunnel requests fail at certificate expiry**

Requests through a Claude Enterprise MCP tunnel start failing on the day its server certificate expires. Who issued the certificate decides how you prevent this. If the setup component issued it, confirm that renewal is running. If you issued it, nothing renews it automatically, and you must deploy a new one before the expiry date. That manual case is what Claude Enterprise calls using your own certificates.